A patent attorney is studying one competitor filing closely. She wants its references, the changes to its claims, its description and the applicant's replies, and she asks which tools deal with a filing at that level.

The IP Author plugin for Claude lists seven tools whose names begin with `application_`:

- `application_citations`
- `application_claim_evolution`
- `application_document_body`
- `application_filewrapper`
- `application_precedents`
- `application_response_arguments`
- `application_spec`

Several names echo what the plugin's marketplace listing says users can inspect: application file wrappers (the record of an application's examination), claims, citations, specifications and response arguments. Going by those names, she would look to `application_citations` for references, `application_claim_evolution` for claims, `application_spec` for the specification and `application_response_arguments` for replies. IP Author's listing says its results are research support, not legal opinions, and should be reviewed by qualified counsel.